Organization settings > Connectors is where owners on Claude's Team and Enterprise plans can disable the specific tool calls that render interactive connectors, the live apps shown inside conversations. Doing so doesn't disable the connector itself, and its text-based tool functionality continues to work normally. Team and Enterprise users who want the interfaces off ask their organization owner to make this change. Individual users have a different control: the "Search and tools" menu in a conversation, which can disable specific connector tools.